A math teacher advising a homework hint app doesn't trust percentages. The developer says the new version, built on the Claude API, gives away fewer answers, and the teacher replies that she will believe it when she reads one.

The final report of `/claude-api hillclimb`, the loop that improves an app against a fixed eval, includes evidence of that kind: two or three before/after transcript pairs. Each pair shows the same prompt under the baseline and under the winning version, side by side, so a reviewer sees the quality change directly instead of taking the score on faith.

The cases are picked to illustrate the behavior that the changes targeted. For this app, the developer chooses problems where the baseline stated the solution outright and the winning version offered a next step, and places the two transcripts next to each other.